**Listing a gateway's models in the `/model` picker**

With `ANTHROPIC_BASE_URL` pointing at an Anthropic-compatible gateway, Claude Code 2.1.126–2.1.128 automatically filled the `/model` picker from that gateway's `/v1/models` endpoint. The automatic lookup ended in version 2.1.129, released May 6, 2026, which required users to opt in. Getting the gateway's models listed again takes the variable `CLAUDE_CODE_ENABLE_GATEWAY_MODEL_DISCOVERY` with the value `1`:

```bash
CLAUDE_CODE_ENABLE_GATEWAY_MODEL_DISCOVERY=1 claude
```